Criteria that Anthropic approved in writing, where a platform has them, are applied ahead of the eligibility list in Enterprise Frontier Safeguards (EFS) onboarding. The list match follows. For a customer who has a direct agreement with the platform, a match means the customer is eligible and has nothing to complete with Anthropic. When such a customer isn't on the list, the platform asks its Anthropic account team.